**Which announcements matter for speed?**

*Been on the same Claude model for a while and haven't followed the news. How do I tell whether anything new on Claude Platform would make my app faster?*

Scan two pages: the features overview and the release notes, where the relevant entries are those dated since your current model was released. A feature, model or setting counts as a latency candidate if it could mean any of these:

- fewer calls
- a shorter time to first token (TTFT)
- fewer output tokens
- faster output
- less time outside the model

For each find, read its own page and classify it by what it changes: a request or display setting, a loop or output change, or a tradeoff. Adopt it only after it passes your eval.